256 MB is the most that one batch submission to Claude's Message Batches API may contain, measured over the whole batch request. A developer who packs in more data than that might see the call rejected with status code 413. The error type in that case is `request_too_large`, which signals that the total request size needs to come down to the limit or below.